# Troubleshooting: "I Don't Know Whether This AI Use Is Okay"

These entries apply the guidance of AI Fluency for K-12 Educators, a course on Claude Academy, to three situations that a teacher may meet.

**Situation: The task involves student information, and I have an AI tool I like.**
Check whether your district has approved the tool. Data protections like FERPA extend to AI tools, and the course's rule is that anything containing student information goes only into district-approved tools.

**Situation: I want help with my data work but can't tell how much to hand over.**
This is a question of Delegation, the course's term for deciding upfront what is worth giving to AI. Before you start, settle on the right task, the right tool and the right data, and decide what remains with you. Separating the parts of data work that are safe for AI from the parts that must stay with the teacher is the course's own example of this move.

**Situation: Policy says nothing about the use I have in mind.**
You are in a gray area, which the course expects educators to encounter. It teaches that responsible use goes beyond rule-following and depends on your pedagogical and ethical judgment where policy offers no clear answer. For moments when you are unsure whether a use is ethical, the course gives four examples of what you can do:

- Pause before going further.
- Consult a colleague.
- Review district guidance.
- Pilot the use cautiously.

These four are examples, and the course asks you to write your own response to uncertainty in your own words.